`mid-conversation-tool-changes-2026-07-01` is the header that developers send with their Claude API requests to use Anthropic's beta for adding or removing tools mid-conversation. With it, a conversation's tool list can change from one turn to the next while the prompt cache stays intact. Anthropic gave the header in its changelog entry of July 24, 2026:

```
mid-conversation-tool-changes-2026-07-01
```